**Building a queue of integration requests**

Yusuf, an operations manager who writes a little TypeScript, wants a morning digest of the integrations that have been requested in his organization. His first attempt stalled when he went looking for a "request ID" to fetch one item.

Connector requests in the Anthropic TypeScript SDK are identified by the directory connector ID. The beta method `client.beta.organization.connectorRequests.retrieve(directoryConnectorID, { ...params })` calls GET /v1/organizations/connector_requests/{directory_connector_id} and returns a `BetaConnectorRequest`. For the digest itself, `connectorRequests.list({ ...params })` calls GET /v1/organizations/connector_requests and returns a `BetaConnectorRequestsPageCursor`.

```ts
const requests = await client.beta.organization.connectorRequests.list({ ...params });
const request = await client.beta.organization.connectorRequests.retrieve(directoryConnectorID, { ...params });
```

Yusuf therefore keys his digest on the directory connector ID. `client` is the SDK client, and `params` stands for each request's parameters.